When `programs.efs` (`Programs.Efs` in C# and Go) comes back empty on a retrieved user profile, the customer has no Enterprise Frontier Safeguards (EFS) status, and the platform follows the fixes for a customer with no status. How the empty value is written depends on the language:

| Context | Empty value |
| --- | --- |
| General form | `null` |
| Python, Rust | `None` |
| Ruby | `nil` |
| Java | `Optional.empty()` |